**Turning the Claude Code sandbox off for a single project**

Someone who enabled the sandbox in their personal user settings found it active in all of their projects from Claude Code 2.1.359 (January 5, 2027) onward. That release made the user-level setting cover every project. Opting one project out is done from inside it, by running the `/sandbox` command there. The setting whose scope changed is `sandbox.enabled`.